"Processes documents" is too broad a description for a Claude skill, according to Anthropic's guide to building skills, which prefers "Processes PDF legal documents for contract review." Another example in the guide, a skill for PayFlow payment processing in e-commerce, states that it is specifically for online payment workflows and not for general financial queries. These edits keep a skill from loading on unrelated requests. The guide labels them being more specific and clarifying scope, and lists them with negative triggers as fixes for a skill that triggers too often.